A Python status script at a survey-analysis firm prints two rows of Claude limits and then crashes on `', '.join(entry.models)`. The third row is not about a model at all. Claude Platform's Rate Limits API also returns groups for other resources, such as the Message Batches API, and for those `models` is `null` and the group has no `display_name`. An example batch entry:

```json
{
  "id": "rlt_01EyY8kq14eviKJPgepbgBH4",
  "type": "rate_limit",
  "group": { "type": "batch", "id": "rlg_01Wn3pBz6kCg9vHtQ7mLxD5a" },
  "models": null,
  "limits": [{ "type": "enqueued_batch_requests", "value": 500000 }]
}
```

Its only limiter is `enqueued_batch_requests`. Checking `entry.models` before joining fixes the crash:

```python
for entry in client.organization.rate_limits.list():
    models = f" ({', '.join(entry.models)})" if entry.models else ""
    print(f"{entry.group.type}{models}")
```

Here `client` is `anthropic.Anthropic()`, authenticated with an Admin API key.